**Q: I'm new to packaging MCP servers. What manifest format does the build-mcpb skill describe, and where does the real schema live?**

The `build-mcpb` skill in Anthropic's mcp-server-dev plugin documents MCPB manifest schema v0.4. An MCPB bundle packages a local stdio server with its runtime, so users can install it without Node or Python. The skill is meant for servers that must touch the local machine.

You will find the skill's description of the schema in `build-mcpb/references/manifest-schema.md`. The schema file itself is `schemas/mcpb-manifest-v0.4.schema.json`, on the main branch of the `anthropics/mcpb` GitHub repository. The plugin lists v0.4 as a version-sensitive claim and last verified it in 2026-03.